At a game studio, the onboarding wiki asks every new programmer to switch Claude Code to isolated execution before starting work. Some do it and some forget, and Tomasz, the IT lead, has no wish to check forty laptops by hand.

Claude Code managed settings replace the wiki reminder. They sit at the top of the settings hierarchy, above command-line arguments, project settings and user settings. Setting `sandbox.enabled` to `true` there forces sandbox mode across the organization.

On Claude Enterprise, an Owner or Primary Owner can set it in the admin console under Organization settings, Claude Code, Managed settings, with no device management tool required. Claude Console (API) access has no native UI for this, so Tomasz would push the setting to machines through MDM or configuration management. A related setting, `sandbox.allowUnsandboxedCommands` set to `false`, blocks unsandboxed execution.